`enabled_events` is checked against the event types that organization webhook endpoints accept. This field sets which events an endpoint receives, and you send it when creating or updating an endpoint under `/v1/organizations/webhooks` (Claude API, beta). A list that includes a type these endpoints don't accept makes the request return a `400`. The error message lists the accepted types, so you can correct the value from the response itself.